**Refusal fallbacks on Bedrock, Vertex AI, Foundry and Claude Platform on AWS**

An application that calls Claude through Amazon Bedrock, Vertex AI or Microsoft Foundry cannot ask the server to retry a refused request on a second model, because the beta `fallbacks` parameter is not available on those three platforms. Claude Platform on AWS is a slightly different case: the parameter is simply not listed for it in Anthropic's docs. On all four, the fallback belongs on the client side, and the component to register on the SDK client is `BetaRefusalFallbackMiddleware`.